**Post-incident review: a cleanup script disabled the production key**

*Background.* In this example, a Claude Platform workspace uses a customer-managed encryption key (CMEK) held in the team's key management service (KMS). A script meant to tidy unused keys disabled it by mistake.

*Why did traffic look healthy at first?* Disabling a key can take up to 1 hour to apply, and requests in flight during that hour might still succeed. The successful responses said nothing about the key's status. Within about an hour of the disable, Anthropic could no longer decrypt the data under the key.

*What did the application see?* Messages API calls in the workspace returned a 400 error with the code `cmek_key_disabled`. The key had moved from In use to Unavailable.

*How was it fixed?* An engineer re-enabled the key, which returned it to In use and brought back access to the protected data. Had the script deleted the key, Anthropic could not have recovered that data.

*What did not come back?* The failed requests weren't retried after the key returned, so the team resubmitted them from its own queue. Retention periods had kept running the whole time, because disabling a key doesn't pause them.

*Action items.*
1. Exclude the CMEK key from the cleanup script.
2. Set up organization webhooks (beta) on the Claude API. They can deliver an event after someone disables a key or removes Anthropic's access, and another when the key works again.
3. Alert on `cmek_key_disabled` errors too, since there are cases where an encryption key event might not arrive.